**Routing MCP tool calls by parameter value without reading the body**

A load balancer, proxy or WAF in front of a Model Context Protocol server may need to act on a tool argument, such as a region, without parsing the request body. Over the Streamable HTTP transport, MCP 2026-07-28 supports this by copying chosen parameter values into HTTP headers. Anything copied becomes visible to network intermediaries, which is why passwords, API keys, tokens and PII SHOULD NOT be exposed this way. The server picks the parameters by annotating them with `x-mcp-header`:

```json
"region": { "type": "string", "description": "The region to execute the query in", "x-mcp-header": "Region" }
```